Before her team adopts a meeting export, a finance analyst named Priya wants to know which columns she will see. The usage reporting guide in the Zoom plugin for Claude flattens each Zoom meeting into nine fields for CSV:

```javascript
const flatMeetings = meetings.map(m => ({
  id: m.id,
  uuid: m.uuid,
  topic: m.topic,
  start_time: m.start_time,
  end_time: m.end_time,
  duration_minutes: m.duration,
  participants_count: m.participants_count,
  host_email: m.host_email,
  has_recording: m.has_recording ? 'yes' : 'no'
}));
```

Seven columns keep their names and values unchanged: `id`, `uuid`, `topic`, `start_time`, `end_time`, `participants_count` and `host_email`. Two are adjusted. The report's `duration` appears as `duration_minutes`, so the header states the unit. The `has_recording` value is converted to the text 'yes' or 'no'. Priya gets one row per meeting with those nine columns.